Where should prompt caching breakpoints go, how is a prefix kept stable, and what is silently invalidating the cache? Which model ID is current, and what are its context window and price? Questions like these about the Messages API have a prepared reference. It also explains offline batches at 50 percent cost, streaming for chat UIs and incremental display, tool use (including the beta tool runner where available) and frequent integration mistakes. Per-language SDK installation, quick start, common patterns and error handling are there too. Claude gets all of it from the `claude-api` Agent Skill.